**The 4D Framework and its outer loop**

Claude Academy's AI Fluency for Small Businesses course organizes work with AI around the 4D Framework, which has four dimensions:

- **Delegation** is deciding what is worth handing to AI in the first place.
- **Description** is communicating your vision so that the model can act on it.
- **Discernment** is judging what came back and feeding that judgment forward.
- **Diligence** is verifying, attributing, and owning the final product.

Two of these dimensions, Delegation and Diligence, form an outer loop that frames every AI interaction. Delegation comes before the interaction and Diligence comes after it. Description and Discernment do the work in between.

**Handing off.** The Delegation half asks you to be thoughtful upfront about three choices: the right task, the right tool, and the right data to bring to AI. It also asks the reverse question, which is what should stay with you. For a business owner with a sales report, deciding which parts of that report are appropriate to share and which remain protected is a Delegation decision.

**Validating.** The Diligence half begins once output exists, and it poses two questions: did AI get this right, and am I owning the result? Answering them involves three actions. You verify the output against what you already know. You are transparent about the role that AI played, including with customers. You stand behind the output.

A simple way to place any activity in the framework is by its timing. Choosing a tool or holding back certain data happens at the opening of the loop, under Delegation. Checking an AI-written summary against your own knowledge of the business and taking responsibility for it closes the loop, under Diligence.